Zoom groups have three kinds of settings endpoints, each with its own read and update scope in the Zoom plugin's granular OAuth scopes reference (repository anthropics/knowledge-work-plugins). All of these scopes end in `:admin` or `:master`. Webinar registration settings are handled by `group:read:registration_settings` and `group:update:registration_settings`. Locked settings go through `group:read:lock_settings` and `group:update:lock_settings`, and a group's general settings through `group:read:settings` and `group:update:settings`.